An interior design studio has built a room-description generator and wants each furniture retailer that uses it to cover its own Claude usage. The studio buys no prepaid credits, because Anthropic sends it an invoice for its API usage.

Linked billing on Claude Platform, part of the Claude Platform OAuth beta, lets retailers link their organizations to the studio's app so that its requests can bill them. The studio's payment arrangement is called invoiced billing, and it earns a shorter route to publication: no Anthropic review, no domain proof and no homepage, although client authentication must be set up first.

The start is unchanged. The app opens in **Testing**, only people on its **Test users** list can link, and each must set a monthly spend cap of $50 USD or less. As a Beta Service, Claude Platform OAuth can change and might not suit production use.